# Support case: files gone after Code session cleanup in Claude Desktop on 3P

A developer writes that a Claude Code conversation has vanished from the terminal, and that scripts from another session are missing. The organization sets `codeSessionRetentionDays`, so Claude Desktop on third-party (3P) deletes Code sessions that have been idle for that many days.

**The terminal conversation.** The developer had imported it with **Help > Troubleshooting > Import Claude Code CLI Sessions…**. An imported session doesn't get a copy of the transcript, and neither does a terminal session that is resumed in **Code**. Both use the file that the terminal keeps in `~/.claude/projects/`, so deleting the session in the app removed that file as well. The app spares the transcript in some cases, such as while Claude Code is running the conversation, or when Claude Code wrote to it within the last `codeSessionRetentionDays` days.

**The scripts.** That session was started without choosing a folder, so its files lived in a private folder that the app created. The folder and everything in it are deleted with the session. It would have stayed had another session still been using it. On Claude Desktop 19.28495.1 or later, a change to any file in the folder within the period would have kept both the session and the folder.

**Why a session of the same age survived.** The app deletes whole sessions in the background and skips any that is running or open on screen, leaving it for a later pass.

**Why a colleague's laptop kept everything.** That device gets its configuration from a server and had lost contact with it. Shortly after that happens, the app stops deleting idle sessions.